If the last memory changes of a removed session are missing on a self-hosted Claude Managed Agents server, the sandbox hadn't saved them, and there is no way to get them back. Prevent the loss by archiving first and allowing 2 minutes to pass. Before archiving, let the session leave the `running` status, because the server can reject the archive request until then, and save any needed files from `/workspace`, whose volume goes away on archive. Only after that pause should you delete a session that uses a memory store.